On Dana's build team, a piece of code steps in whenever the agent asks to run a shell command and swaps some commands for a company wrapper script. The wrapper is on the team's list of commands excluded from the sandbox, and Dana wants to know where the swapped command actually runs.

That code is a `PermissionRequest` hook, and version 0.3.328 of the Claude Agent SDK for TypeScript changed how a shell command rewritten by such a hook is treated. The rewrite's own permission check now decides the sandbox, so a rewrite that is excluded from the sandbox runs outside it.

From 0.3.328 on, Dana's wrapper therefore runs unsandboxed. She reviews each command that her hook can produce against the exclusions. Rewrites are affected only in `PermissionRequest` hooks; `canUseTool` was unchanged by this release.